Priya administers her company's Claude organization, and the support team wants Claude's sessions to be able to reach a vendor's status site. She wants to add that rule from a script, and she needs the address to call.

The feature is a Bundle Domain, part of the Claude API's beta Claude Tag organization endpoints. A Bundle Domain is a network rule that allows or blocks requests in the sessions that can use a given Bundle. Priya creates one with a POST request whose path carries the Bundle's identifier, which starts with `capp_`:

```
POST https://api.anthropic.com/v1/organizations/claude_tag/bundles/$BUNDLE_ID/domains
```

She replaces `$BUNDLE_ID` with a value such as `capp_011CZkZjLP1cWxj5EtMmdgbq`. In an Anthropic-hosted environment, the rule does not apply to Claude's fetch tool or to API requests and Git operations on GitHub.